A help desk technician wants to see what a trader's computer holds from Claude in Office, but he is nervous about running anything that could break a working setup during market hours.

The export scripts in the `claude-for-msft-365-install` plugin (anthropics/financial-services repository) are read only. There are two: `scripts/export-addin-data.sh` for macOS and `scripts/export-addin-data.ps1` for Windows. They read Office's storage and write only to the folder the person running them names. They never modify, move or delete anything in Office. When run with no arguments, they just print what they found, which gives the technician his inventory of the Claude Office add-in's data:

```bash
./scripts/export-addin-data.sh                      # macOS: list
```

```powershell
.\scripts\export-addin-data.ps1                     # Windows: list
```